Grade context on a hillclimb results page beyond `report.html` consists of what the case expects and the grader's reasoning, both placed beside the grade. A hillclimb improves a Claude app through rounds scored by an eval. Two limits apply. Expected answers are left off if the app under test can read the flow directory, where the page is written. A judge explanation from the held-out test split is linked as a file and is never embedded or quoted.